**Claude Desktop 19.9903.1**

Claude Desktop 19.9903.1 is the earliest version that administrators of Claude Desktop on 3P with the Claude API should have on every device before February 16, 2027. Claude Code's built-in safety check for Auto mode ends that day, and afterward turns in Auto mode can fail on earlier versions. Order matters for administrators who install Claude Code on SSH hosts themselves: those hosts get updated first.